**Scheduled tasks that use the Gmail connector**

Scheduled tasks in Claude each have their own approval mode. For a task that uses the Gmail connector, select **Manual** if you want to approve each email change. When Claude asks for approval and you select **Allow for all scheduled runs**, later runs can use that tool without asking. To undo it, open the scheduled task, set it to **Manual**, and remove any approval under **Always allowed**.